Two moments in safety enforcement became webhook events on October 20, 2026: Anthropic placing a restriction or ban on one of an organization's user profiles (each standing for an end customer), and that restriction or ban ending. To receive them, an organization contacted its Anthropic account team for access, then registered webhook endpoints through `/v1/organizations/webhooks` with the `webhooks-2026-10-07` beta header. This beta addition to the Claude Admin API was called organization webhooks.